**How to start combining Projects and Skills on Claude.ai**

Anthropic's guide "Skills explained," published March 5, 2026, gives Claude.ai users three starting steps. Skills are folders of instructions, scripts and resources that Claude loads when they are relevant to a task, and a Project holds documents and context for a specific initiative.

1. Enable Skills in Settings → Features.
2. Create a first project at claude.ai/projects.
3. Try combining project knowledge with Skills on your next analysis task.

For the third step, it helps to know what each part contributes. Anthropic states the key difference in two short quotations: Projects say "here's what you need to know," and Skills say "here's how to do things." A Project is a knowledge base that you work inside. A Skill is a capability that works everywhere, in any conversation and any project.

The guide recommends using the two together when you want persistent context and specialized capabilities at once. Its example sorts the material like this:

- **In the Project:** a project named "Product Development" contains product specs and user research.
- **In Skills:** Skills handle creating technical documentation and analyzing user feedback data.

Under that arrangement, the specs and research are the knowledge Claude works within for that initiative. The documentation and feedback-analysis procedures are capabilities, so they also work in conversations and projects outside "Product Development."